**How a team learns that AI disclosure is normal**

Colleagues get a concrete example to copy when a team lead shows how AI helped draft a document and which parts were changed in review. They also see that disclosure carries no suggestion of weakness when their manager discloses AI use on the manager's own deliverables. Transparency spreads, but it needs a visible starting point, and leaders supply it. In Anthropic's AI Fluency approach, the tool for this is the AI diligence statement, which records what AI did, what the person did, and how the result was verified.